A custom Claude artifact is what Claude builds for work that fits none of the standard kinds, like a quiz or a planner. To change one, the user asks Claude in the conversation or leaves a comment with Send to Claude checked. The same two routes apply to the charts and numbers in a dashboard artifact, a kind made with Claude Data on paid plans (Pro, Max, Ultra, Team, Enterprise).